# Code review: a bash script that blocks a connector

A Claude Enterprise administrator submitted this script. It calls the Set Connector Request Block endpoint of the beta Connectors API, which is unavailable to Claude Platform (Claude Console) organizations and to organizations with HIPAA readiness enabled.

```bash
status=$(curl -s -o body.json -w '%{http_code}' \
    https://api.anthropic.com/v1/organizations/connector_request_blocks/$DIRECTORY_CONNECTOR_ID \
    -X POST \
    -H 'Content-Length: 0' \
    -H 'anthropic-version: 2026-10-21' \
    -H 'anthropic-beta: ce-connectors-2026-09-16' \
    -H "Authorization: Bearer $ANTHROPIC_API_KEY")

if [ "$status" != "200" ]; then
  echo "Failed. Nothing changed."
fi
```

**The request is correct.** It is a POST with an empty body and `Content-Length: 0`, and it sends the version, beta and authorization headers.

**The failure message is wrong.** The endpoint sets a block in steps that each take effect on their own. After a `503`, the call may have stopped partway, with the members it denied still denied and no block recorded. The script should repeat the call, which finishes the work.

**Repeating is safe for an existing block.** When a block is already present, the endpoint leaves it as it is and returns it.

**The error code goes unread.** Add this line:

```bash
code=$(jq -r '.error.details.error_code' body.json)
```

Apart from the general HTTP errors, the endpoint has two codes, `sandbox_egress_restricted` (HTTP 403) and `block_not_recorded` (HTTP 503). The second means that every waiting member was denied and only the block is missing.

**The retry needs an exit.** If the directory stops showing the connector before the repeat, the repeat returns `404`. The script should then tell the operator to deny the Connector Request with `block`, which sets the block instead.